Morningstar Credit Analytics is a listing in the Claude marketplace on claude.com. Its one-line description reads "Structured credit insights and analytics." The listing page carries an "Add to Claude" button, which is how a user adds it to Claude. Below that description, Morningstar presents the offering as a connector and names the tools that come with it.